Out of scope is the speed-to-lead bucket, in Anthropic's Small Business plugin, for inquiries about the wrong service, outside the area, too small, or concerning something the owner does not do. The skill says to still answer these: state plainly that it isn't a fit and, when possible, name someone who is. Its reasoning is that owners get real referral flow back from doing so, while the alternative is a public review complaining that nobody replied.